**An Eval's Life Cycle: Where the Health Checks Belong**

Teams selecting a model, prompt or configuration for a Claude API application need the eval's verdict to be real. An unsound eval yields confident-looking numbers aimed in the wrong direction. Hillclimbing on it, which means iterating toward a higher score, makes matters worse: the gains belong to an artifact and nothing worthwhile ships. The eval health checklist guards against this at several stages.

| Stage | Role of the checklist |
|---|---|
| Writing a new eval | Each item is a requirement that the runner, grader and case set satisfy from the start, without waiting for a flag. |
| Adopting an existing eval | The items serve as verification, finished before any work is layered on top. |
| Just before the first full paid pass | Run the checklist again. |
| Just before round 1 of a hillclimb | Run the checklist again. |

The last two rows apply however the eval came to exist.

At each stage, two questions tie the eval to its purpose. Task design asks what the cases request, what counts as correct, and whether the set overall can distinguish the systems being compared. A separate check asks whether the eval can detect the change you are after, with enough signal to base a decision on.

Answering the task design questions requires looking closely at actual cases. Pull twenty to fifty of them, stratified across `tags[0]` where that tag exists and uniformly at random otherwise, and put that sample through the per-case checks. Having another person read a few raw cases adds value too, because human readers notice problems that no checklist lists.